A developer at a transit agency, Luis, has finished a Model Context Protocol (MCP) server, which publishes schedule tools that Claude can call. His administrator asks for its address. Luis has several candidates: an `http://` test address, a short vanity link that forwards visitors, and the real endpoint.

In Claude for Government, the administrator adds the server as a connector (a link between Claude and an external service) under **Settings > Config** on the **Connectors** card. The **Server URL** field takes the address of the server's MCP endpoint, and two rules apply. It must begin with `https://`, which excludes the test address. It must also be the address that the server answers on, not one that redirects to it, which excludes the vanity link. Luis sends the endpoint itself, for example:

```
https://schedules.example.gov/mcp
```